**data-consolidate: partly overlapping windows**

When the date windows of a plant's sources overlap only in part, the data-consolidate skill in Claude for Manufacturing states the overlap in dates and offers exactly two choices, named as such. The skill's own example reads: "(1) narrow the join to the overlap, 2026-08-01 to 2026-08-31, or (2) wait for the next export and re-run." It never offers a single choice and never narrows silently. Whichever option the user picks, every total is labelled as scoped to that window.